launch-your-agent, a Claude Code skill from Anthropic, leaves its user with a live managed agent in their Console. That result, built on Claude Managed Agents, consists of an agent, an environment and a graded run. A scheduled deployment is included as well, on the condition that the user's task recurs.